**Q: Our group DM has someone from a partner company through Slack Connect, and Claude won't reply. I figured setting guest access to Full access would fix it. Which setting am I missing?**

There isn't one. Claude Tag doesn't answer in a group DM that includes someone from another company through Slack Connect, and no setting changes that. The **How should Claude work in channels with guests** value, including **Full access**, has no effect on this case. It decides what happens when a Slack guest is in a group DM in a workspace outside Enterprise Grid.

One related case also produces no answer. On Enterprise Grid, Claude Tag doesn't answer in a group DM when the people in it share no workspace.